**I just sent off one of the applications on my list. Presumably the chart Claude made is a fixed snapshot and I have to start from scratch?**

You don't have to start over. Tell Claude in Claude.ai chat what has changed, and it redraws the grant options chart with the update. After submitting an R03 application, for example, you could write:

```text
I submitted the R03 yesterday. Redraw with that one marked as in-progress and re-rank what's left.
```

Claude moves the submitted grant to in-progress, and the remaining dots re-rank. To repeat this later in the season, save the chart as an Artifact from the options that appear when you hover over it.